**Can one strong control stand in for the others?**

*To keep configuration simple, I'd like to pick the single tightest control in Managed Agents and skip the rest. Probably network restrictions. Reasonable?*

No, because the limits in a Claude Managed Agents (beta) deployment do not replace each other. Each part, such as the agent loop, the sandbox tools, vault secrets, and custom tools, has its own limits.

Take the network case. Limiting the environment's allowed hosts does not stop the agent from using a credential on a host you allowed. If your orders service is on the list and the agent has a credential for it, the host limit does not block that use. Approvals for risky actions and narrow key permissions, set at the issuing service, are still needed.